**The Smart Embed event surface in Zoom Contact Center**

Smart Embed is one of the Zoom Contact Center web areas described in the Contact Center Web Reference Map of the Zoom plugin for Claude, kept in Anthropic's knowledge-work-plugins repository. According to that map, its event surface covers four groups: init/config events, engagement and channel events, contact search request/response patterns, and resize and interaction events. The map gives exact names for the init/config group only:

```
zcc-init-config-request
zcc-init-config-response
```